A logistics company has just moved Claude Desktop to the Enterprise Admin Console, with Microsoft Foundry as its inference provider. The first dispatcher to sign in reports that her history is empty, although a friend at another firm kept everything after a similar move.

The cause is the default for automatic import, the feature that copies users' earlier work on the device so it appears under the organization. That default follows the inference provider the console gives the user. For Claude Platform on AWS, Claude Models on Google Cloud (Anthropic managed), and Microsoft Foundry it is off; for any other provider it is on. On those three, users begin with no history, and Claude Desktop copies nothing until an admin turns on **Automatically import earlier third-party sessions** on the **Capabilities** page.